Check which release your Claude Enterprise MCP tunnel runs before trying to learn its certificate authority (CA) fingerprint. Below 3.0.0, the value comes from the Anthropic account team, and every certificate must stay unrevoked until they have given it to you. From 3.0.0 onward, you get the value yourself by running the CA fingerprint command that fits the install: the Helm command, the Docker Compose command, or the command for an install with your own server certificate.